Each night, a script for a car repair advice line replays the day's saved chats to score answer quality. It wants one fixed model, so it configures no backups and sends no beta. Some transcripts, however, contain a block of type `fallback`, left by the daytime service when one model declined and another took over. That block belongs to server-side fallback, the Claude API beta that retries refused requests on another model.

The Claude API accepts a `fallback` block only together with a `server-side-fallback` beta, and the requirement applies even to a request that doesn't set `fallbacks`. The script should add the beta header value `server-side-fallback-2026-07-01` and can keep `fallbacks` unset. Deleting the block instead is risky: a request with thinking from both sides of it is rejected when the block is missing.